A media company is giving both its staff writers and its interns a content app inside Claude. The admin wants interns to have fewer abilities, but the permissions screen in the setup shows no way to choose differently for each group.

In Enterprise-managed auth, which lets admins on Claude's Team and Enterprise plans authorize a connector centrally, the Scopes step of the Managed authorization setup sets which permissions Claude can request when members connect. Those permissions apply to every role selected on the Roles step. Narrowing for one role happens on that role's Connectors tab. The admin chooses the permissions writers need on the Scopes step and clicks "Save & turn on." He then goes to Organization settings > Roles, opens the interns' custom role, and narrows the permissions on its Connectors tab.